**When package resolution fails or a new package is needed**

A proxy that blocks PyPI is the suspect to rule out when `uv sync` cannot resolve packages. The install is small, with just four dependencies in `pyproject.toml`: `python-dotenv`, `pyyaml`, `rich` and `anthropic`. Anyone who wants another one brings it in this way:

```bash
uv add <pkg>
```

This advice applies to Anthropic's StockPilot workshop, the inventory-agent exercise in the `agent-decomposition` folder of the anthropics/cwc-workshops repository.